**CMEK external key activity types in the Compliance API**

`org_external_key_created`, `org_external_key_updated`, `org_external_key_validated` and `org_external_key_deleted` are activity types in the Claude Compliance API activity feed, which is read with `GET /v1/compliance/activities`. They record that a CMEK external key config was created, updated, validated against the customer's KMS, or deleted, in that order. All four include a string field named `external_key_id`, whose value is the tagged ID of the external key config that the activity concerns.